How to query each platform and how to rank the sources found are documented in two separate files within Tribe AI's Brand Voice plugin for Claude Cowork. Platform-specific query patterns are written down in `search-strategies.md`. The algorithm for ranking sources, along with its categories, appears in `source-ranking.md`. Both are reference files of the `discover-brand` skill, kept under `skills/discover-brand/references/`.